The fully qualified names `com.anthropic.models.beta.sessions.events.EventSendParams` and `com.anthropic.models.beta.sessions.events.BetaManagedAgentsUserMessageEventParams` identify the two classes that a Java file imports in order to send a user message to a Claude Managed Agents session. The first builds the request passed to `client.beta().sessions().events().send(...)`, and the second builds the message event placed inside that request. Both are beta classes of the Anthropic Java SDK and share one package.

```java
import com.anthropic.models.beta.sessions.events.BetaManagedAgentsUserMessageEventParams;
import com.anthropic.models.beta.sessions.events.EventSendParams;
```